Aisha, a doctoral student in tumor immunology, suspects that the mix and arrangement of cells in a tumor is linked to how long patients live. She needs a way to count the cells, study their layout and test her idea across a group of patients.

Owkin's listing on the Claude marketplace names three uses for HistoPLUS, the agent that the Owkin connector currently powers, and they line up with her three steps. According to Owkin, researchers can use HistoPLUS to quantify distinct cell types, to analyze complex spatial tumor microenvironments, and to validate hypotheses through cohort-level survival analysis.

HistoPLUS works on H&E slides from the TCGA database, so Aisha's question would be tested on that data. The survival analysis is described as cohort-level, meaning that it concerns a group of patients. Among the connector's tools are `list_cell_types`, `list_cohorts` and `survival_analysis`.